Create Agent, the Managed Agents beta endpoint of the Claude API, takes a curl call with four headers and a JSON body. The pattern below sets the model to `claude-opus-5-5`, names and describes the agent, attaches metadata, enables multiagent workflows and includes the agent toolset. Replace the `...` in `system` with the agent's system prompt.

```bash
curl https://api.anthropic.com/v1/agents \
    -H 'Content-Type: application/json' \
    -H 'anthropic-version: 2026-10-21' \
    -H 'anthropic-beta: managed-agents-2026-04-01' \
    -H "Authorization: Bearer $ANTHROPIC_API_KEY" \
    -d '{
          "model": {"id": "claude-opus-5-5", "effort": "high", "speed": "standard"},
          "name": "My First Agent",
          "description": "A general-purpose starter agent.",
          "metadata": {"foo": "bar"},
          "multiagent": {"type": "multiagent_20261001", "workflows": {"type": "enabled"}},
          "system": "...",
          "tools": [{"type": "agent_toolset_20260401"}]
        }'
```